Half-alive conversations puzzle a developer at a climbing-gym chain. After the route-setting workspace was removed, an old chat remains readable but will not accept anything new. That workspace began as a classic project on Claude Enterprise and was upgraded to the new projects experience.

Chats of an upgraded classic project can continue in sessions in the cloud. Upgrading moves most of the owner's sessions in it to the new project, so the Compliance API's Delete project can delete some of those sessions. A chat that loses its session stays, and Get chat messages still returns its messages. It can, however, stop taking new messages and lose content that only its session held.

To remove the chat permanently, call Delete chat with a Compliance Access Key holding `delete:compliance_user_data`:

```bash
curl --fail-with-body -sS -X DELETE \
  "https://api.anthropic.com/v1/compliance/apps/chats/claude_chat_01H5CWunD7RpVJ5bHa8RCkja" \
  -H "x-api-key: $ANTHROPIC_COMPLIANCE_ACCESS_KEY" \
  -H "anthropic-version: 2026-10-21"
```